**Actor checks in the Claude Code GitHub Action**

The Claude Code GitHub Action applies two checks to the triggering actor, meaning the user or bot whose event started the workflow. The write access check looks at whether the user can write to the repository on issue and pull request events. The human actor check rejects bots that aren't listed in `allowed_bots`. Both happen before Claude starts, and they are part of interactive mode (no `prompt` input) as well as automation mode (`prompt` provided). A rejection from either one fails the run.